Claude Mythos 5.2 and Claude Fable 5.2 accept earlier reasoning from a long list of models when a conversation is switched onto them. A replayed `thinking` block is kept if it came from the other model of the pair, Claude Fable 5.1, Claude Mythos 5.1, Claude Fable 5, Claude Mythos 5, Claude Opus 5.5, Claude Sonnet 5.5, Claude Haiku 5.5, Claude Opus 5, or an earlier Opus, Sonnet or Haiku model. This preserved-thinking behavior is the same on every platform that offers both models involved, Amazon Bedrock and Microsoft Foundry included.